A head of product development at an investment business has a queue of new ideas waiting for testing and asks whether a newer model has shortened that cycle anywhere. Anthropic's case study of Jane Street, a global trading firm, makes two claims about Claude Fable that bear on the question. Fable enables the firm's AI agents to take on longer, multi-step tasks. It has also cut the time Jane Street needs to run experiments and test new financial tools. The case study explains why this counts: Jane Street's edge depends on research speed. As an example of the time saved, it cites a researcher who migrated a large Python codebase to a more robust language in about a week.